**Q: Our clinic's patient channels in Slack all have "patient" in the name. Can we stop Claude from ever joining them, even if somebody invites it by mistake?**

Claude Tag, the Claude app that works in Slack, can block channels by name. At `claude.ai/admin-settings/claude-tag`, go to **Claude's access > Channels > Slack**, open the **Advanced** tab, and under **Channels** add the naming patterns your workspace uses for clinical or patient channels to **Blocked channel patterns**. For example:

```
*-patient-*
```

Claude won't read or respond in a matching channel even if someone invites it. The exception is some Enterprise Grid setups, where that guarantee doesn't hold, so check whether yours is affected before relying on the block to keep protected health information away from Claude.